Rafael, a data engineer, knows he will never remember to press save at the end of a late debugging session. He wants his Claude Code work stored and brought back even when he just closes the terminal and goes home.

The Remember plugin relies on hooks for this, which run automatically in the background. It installs two of them in Claude Code: SessionStart and PostToolUse. After installation, sessions are saved and restored through these hooks with no manual intervention needed. Rafael installs Remember once and then works as usual. His sessions are captured and compressed through Claude Haiku into tiered daily logs, and when he starts a new session, Claude already has context from his previous work. The plugin also offers a `/remember` slash command for a handoff document, but the automatic saving and restoring is done by the hooks.